Access Transparency is linked to both choices that Enterprise Data Controls offers on Claude Platform. Those choices apply to Anthropic-managed storage: using a customer-managed key, held in the organization's own key management service, or turning off Anthropic Human Review. Either one can turn on Access Transparency. Organizations receive Enterprise Data Controls together with Enterprise Frontier Safeguards (EFS), which is in beta, when they accept the terms that cover the two.